**Discovering model capabilities through the SDK**

So that SDK consumers can discover what a model is capable of, Anthropic extended the model info that Claude Code's SDK provides. The change was part of Claude Code 2.1.49 and covered effort and adaptive thinking. The three fields it added are named `supportsEffort`, `supportedEffortLevels` and `supportsAdaptiveThinking`.